# `it needs settings that Claude Code downloads from Anthropic`

`it needs settings that Claude Code downloads from Anthropic` is a reason given when Code Mode, Claude Code's experimental feature for making tool calls from JavaScript, didn't start. One fix is to update Claude Code so that it meets Code Mode's telemetry settings requirement. The other keeps your current version: unset the variable that turns off feature-flag fetching, then start a new session. `DISABLE_TELEMETRY` is one such variable:

```bash
unset DISABLE_TELEMETRY
```